# Design note: adopting self-hosted sandboxes for Claude Managed Agents

**Context.** Our agents will execute tools on our own infrastructure through a `self_hosted` environment, a queue of sessions served by a process called an environment worker. This note records the platform constraints that shape the design.

**Release status.** The feature is in beta and uses the header `managed-agents-2026-04-01`. It is offered in beta on the Claude API, on Claude Platform on AWS, and on Claude Models on Google Cloud (Anthropic managed).

**Worker implementation.** On the Claude API we can start from a prebuilt worker. The `ant` CLI includes one, and so do the SDKs for Python, TypeScript and Go. Should we prefer a sandbox provider, Cloudflare, Daytona and Modal are among those that publish their own platform guides. A move to Google Cloud would add engineering work, because customers there write their own worker against the Environments Work endpoints.

**Model selection.** The model is a setting on the agent, so the environment configuration carries none. Self-hosted sandboxes work with every Claude model that Managed Agents offers, so self-hosting does not narrow our options.

**Data retention.** Sessions are stateful, and transcripts persist until someone deletes them. Zero data retention (ZDR) is not available for this feature, apart from self-hosted Managed Agents under Legacy ZDR.

**Hosts.** For the `ant` worker we need Linux or macOS with `/bin/bash` at precisely that path, and outbound HTTPS is the only connectivity required. macOS hosts carry two caveats: the bash tool uses the system's Bash 3.2 even when Homebrew has installed something newer, and the host must be prepared before memory stores are used.